Karim is working through Claude Academy's Introduction to Model Context Protocol course. He has just written the client code that lists and fetches the server's message templates, and he wants to see it work without writing a separate test script.

The course's example command-line interface (CLI) lets him check directly. In Model Context Protocol (MCP), those templates are prompts. Once prompt functionality is implemented in the client, typing a slash (`/`) makes the server's available prompts appear as commands. Selecting one such as "format" asks him to choose from the available documents, with a dropdown listing deposition.md, report.pdf, financials.docx, outlook.pdf, plan.md and spec.txt. A completed command looks like this:

```
/format plan.md
```